Priya, in her first year at an advisory firm, reads a prep document and wonders why the opening never says whether the client's numbers look healthy. The document came from the `/pre-meeting` skill in Anthropic's Claude for Financial Advisors plugin, and the wording is deliberate.

The template has the Executive Summary describe each figure as within or outside a reference, "never good or bad". The reference is the yardstick named in the document's Data Note, for example a dated IPS (investment policy statement) or an assigned model portfolio. When the household has no such yardstick, the summary says "no stated reference on file". This fits how the plugin divides the work: Claude gathers, organizes, compares and presents information, and the advisor exercises judgment. Whether a figure outside the reference matters is Priya's call or her senior advisor's.